**`has_more` and `next_page` in List Compliance Roles**

`has_more` and `next_page` are the pagination fields in the response of List Compliance Roles, the Claude Compliance API endpoint at `GET /v1/compliance/organizations/{org_uuid}/roles`. The boolean `has_more` reports whether more records exist beyond the current result set. `next_page`, a string or null, is the token to send as the `page` parameter of the following request. This fragment shows both:

```json
"has_more": true,
"next_page": "cGFnZV90b2tlbl9leGFtcGxlXzE3MzQ1Njc4OTA="
```